To see which versions a particular agent has in the Claude Managed Agents beta API, send a GET request to the agent's path with `/versions` appended, putting the agent's ID in place of `{agent_id}`:

```
GET /v1/agents/{agent_id}/versions
```

This operation is called List Agent Versions. It is distinct from List Agents, which is a GET request to `/v1/agents` with no agent ID in the path.